**Signal reference: reading a GKE cluster that left `v1alpha1` early**

This table is for operators of self-hosted Claude Managed Agents whose GKE cluster hit 1.37.2-gke.1325000 with the move from Agent Sandbox `v1alpha1` to `v1beta1` incomplete. Start by running `kubectl api-versions | grep agents.x-k8s.io`.

| Signal | Meaning | Response |
|---|---|---|
| Two API versions listed | Stored versions need repair | Patch each CRD's status, relist until only `v1beta1` shows, then use the next row |
| Only `v1beta1` listed | GKE has removed the old API | Reinstall the sandbox chart where an install still uses `v1alpha1`; elsewhere, run the loop that repoints owner references to `v1beta1` |
| Dispatcher logs `failed to convert object version` | A resource type still records `v1alpha1`, which blocks every sandbox from starting or resuming | Repair the stored versions |
| `helm install` fails during a reinstall | Varies | Fix the cause and rerun the reinstall commands; add `--force-conflicts` when the sole conflict is `.spec.replicas` |
| Admission policy rejects Secret patches | The owner-reference loop can't edit Secrets | Remove `secrets,` from the loop |

The status patch looks like this, repeated for `sandboxclaims`, `sandboxtemplates`, and `sandboxwarmpools` under `extensions.agents.x-k8s.io`:

```bash
kubectl patch crd sandboxes.agents.x-k8s.io --subresource=status \
  --type=merge -p '{"status":{"storedVersions":["v1beta1"]}}'
```

Three cautions apply. The patch could make all objects of a type unreadable, so contact Google Cloud support beforehand unless the move's re-store loop patched every object on 1.36.3-gke.1767000 or a later 1.36 version. Never answer a failed reinstall with `helm uninstall`, which takes the sandboxes' network policies with it. And once Secrets are out of the loop, deleting a pre-move sandbox means also deleting its `<sandbox-name>-nonce`-prefixed Secrets, or its session can't receive a new sandbox. Every path ends with checking the migration.